Lowering effort, tightening a budget or changing the model on Claude API traffic with no eval behind it should be proposed and left unapplied. A person comparing a few real answers before and after is not sufficient evidence for such changes, because they alter what the model can do. The same quick review is enough to gate a change that leaves quality alone, whose result is then tracked by cost only. The first group are tradeoff levers and must wait for an eval; the second group are free wins.